It is late in an on-call shift, and Owen, a site reliability engineer, wants a quick look at the jobs in one environment. He has only a terminal and no wish to write a program for a one-off check.

A single curl command against the Claude API does it. The beta List Work Items endpoint lists the work items in an environment:

```bash
curl https://api.anthropic.com/v1/environments/$ENVIRONMENT_ID/work \
    -H 'anthropic-version: 2026-10-21' \
    -H 'anthropic-beta: managed-agents-2026-04-01' \
    -H "Authorization: Bearer $ENVIRONMENT_KEY"
```

Owen sets `ENVIRONMENT_ID` to the environment's ID and `ENVIRONMENT_KEY` to the environment key. That second value matters: the endpoint accepts the environment key as a bearer token and rejects a Claude API key. With no `limit` parameter, the call returns at most 20 work items. This form targets `api.anthropic.com`; Claude Platform on AWS and Claude Models on Google Cloud (Anthropic managed) use different URLs and their own platform credentials.